**`type`, `id`, `name` and `issuer_url` on a federation issuer**

In the example response of the Claude API's List Federation Issuers endpoint (`GET /v1/organizations/federation_issuers`), these four fields describe an issuer. `type` is `"federation_issuer"`, `id` begins with `fdis_`, `name` is `github-actions`, and `issuer_url` is `https://token.actions.githubusercontent.com`. The issuer object carries further fields that are not shown in this excerpt.

```json
{
  "id": "fdis_01SDCCSbTxrXDpWc1phhtcfK",
  "issuer_url": "https://token.actions.githubusercontent.com",
  "name": "github-actions",
  "type": "federation_issuer"
}
```